Not everything that arrives while Claude streams a weather briefing is text for the sailors to read. A developer writing a marina dashboard in C# needs to tell the incoming items apart, and react only to those carrying a new piece of content.

In the Claude API C# SDK, each item read from a `client.Messages.CreateStreaming` stream is a `RawMessageStreamEvent`. Its kind is checked with TryPick methods. Such a method works as an `if` condition and hands back the picked event through an `out` variable, so the check and the extraction happen in one step. For a content block delta, an incremental piece of a content block, the call is `streamEvent.TryPickContentBlockDelta(out var delta)`:

```csharp
await foreach (RawMessageStreamEvent streamEvent in client.Messages.CreateStreaming(parameters).CollectAsync(aggregator))
{
    if (streamEvent.TryPickContentBlockDelta(out var delta))
    {
        // work with delta
    }
}
```

Here `parameters` is the `MessageCreateParams` request and `aggregator` is a `MessageContentAggregator`, which collects the events for the final `Message`.